**The `tool.check` event in Claude Code mods**

`tool.check` is a Claude Code mod event that fires once the `PreToolUse` hooks, the hooks that settings files and plugins configure for tool calls, have run. A mod's hook on this event can answer with `allow`, but that answer has limits: certain permission rules and certain `PreToolUse` hook decisions can't be replaced by it. A mod author should not assume that returning `allow` from `tool.check` overrides everything decided earlier.